# Claude Code activities in the compliance feed: profile updates and zero data retention

The compliance activities feed, served by the Claude API at `GET /v1/compliance/activities`, lists recorded activities for the authenticated tenant. Two of its activity types describe changes to how an organization configures Claude Code.

The first is `org_claude_code_managed_settings_profile_updated`, whose object is named `OrgClaudeCodeManagedSettingsProfileUpdated`. It appears when a Claude Code managed-settings profile is renamed or when its settings document is replaced. The record points at the profile by identifier and version and never includes the settings document. Three fields do the pointing:

- `profile_id` is the tagged ID of the updated profile, in the form `cmsp_...`.
- `previous_version` is the profile's version number immediately before the change.
- `current_version` is the version number immediately after it.

An optional `attestations` array can accompany them, as can an optional `updated_fields` array of strings. The latter holds `"name"`, `"settings"`, or both, according to which fields the update carried. It describes what the request wrote and is not a comparison of values. A request that writes the profile's existing name again still has `"name"` listed.

The second type is `org_claude_code_zero_data_retention_disabled`, with the object name `OrgClaudeCodeZeroDataRetentionDisabled`. It records that a primary owner turned off zero data retention for Claude Code. From then on, Claude Code content is retained according to the organization's data retention settings. This activity has no fields of its own beyond `type`, `actor`, `id`, `created_at`, `organization_id` and `organization_uuid`, so the type name itself states the change.